One bearer token and one region are enough to build a client for Claude on Amazon Bedrock in both C# and TypeScript, with the token replacing AWS credentials. C# nests the two values in a credentials object:

```csharp
var client = new AnthropicBedrockClient(
    new AnthropicBedrockApiTokenCredentials { BearerToken = "your-bearer-token", Region = "us-west-2" }
);
var response = await client.Messages.Create(new MessageCreateParams
{
    Model = "us.anthropic.claude-opus-4-6-v1",
    MaxTokens = 1024,
    Messages = [new() { Role = Role.User, Content = "Hello!" }],
});
```

TypeScript passes them flat, as `new AnthropicBedrock({ apiKey: "your-bearer-token", awsRegion: "us-west-2" })`, after `import AnthropicBedrock from "@anthropic-ai/bedrock-sdk"`, then calls `await client.messages.create({ model, max_tokens, messages })`. For a model numbered 4.6 or lower, stay on an SDK version that predates API version `2026-10-21`.